An office manager at a youth music charity is collecting paperwork before the first application season and wants to know which official numbers and letters she needs, and why.

The grant-rfp-writer skill in Anthropic's Small Business plugin answers with the identity and registration fields of its organization profile, each with a reason:

- **Legal name and entity type:** eligibility turns on it constantly.
- **EIN:** required on nearly every application.
- **UEI (Unique Entity ID):** mandatory for federal awards.
- **CAGE code:** used in federal contracting.
- **SAM.gov status and expiry:** an expired registration is an instant disqualification.
- **State charity registration:** required in most states to solicit funds.
- **501(c)(3) determination letter:** attached to nearly every foundation application.

She records these once in the profile, and every later step of the skill reads them from there.